A request to the Claude API's `/apps/chat/projects` organization analytics endpoint is rejected if it groups or filters by product surface through `group_by[]` or `filter[]`. Other analytics endpoints have the dimension but with differing sets of values. Plugin attribution exists only for `cowork`, `claude_code` and `chat_cowork_unified` (Chat and Cowork unified), so `/plugins` shows just those three. Artifacts are created on those surfaces plus `chat`, which gives `/artifacts` four possible values. The dimension that varies this way is `product`.